**Working without any matter selected in privacy-legal: possible?**

Yes, with `/privacy-legal:matter-workspace none`. The privacy-legal plugin in Anthropic's claude-for-legal repository tracks which client matter is in use through the `Active matter:` line of the practice-level CLAUDE.md, the file that holds the practice profile. The `none` subcommand of the matter-workspace skill sets that line to this value:

```
none — practice-level context only
```

The skill confirms the change with the user. Its purpose is to detach from any active matter so that work happens at practice level only. The same value is written when you close the matter that was active.